**An edit that invalidates the whole prompt cache**

If the entire prompt cache of a Claude API conversation is invalidated between two turns, one cause to check is a change at the very start of the prompt prefix. Tool definitions occupy that spot. Adding, removing or editing an entry in the tool list therefore discards the whole cache rather than a part of it. For this reason, applications normally leave the `tools` parameter unchanged from the first turn to the last.